Honeycomb Beelines are End of Life, and the migration path that the Honeycomb plugin for Claude supports leads from them to OpenTelemetry. Someone planning that move might ask Claude to "replace Beelines", "migrate from Beelines" or "migrate to OTel". All three requests are trigger phrases for the plugin's skill on this subject, which is named `beeline-migration`.